# Choosing a platform and `multiagent` type for Claude Managed Agents

Multiagent orchestration lets one agent in a Claude Managed Agents session coordinate with others. Three questions settle which configuration is open to you.

**Where does the agent run?** The feature has beta status for every model, and it requires the beta header `managed-agents-2026-04-01`.

| Platform | Status | Restriction |
| --- | --- | --- |
| Claude API | Beta | None listed |
| Claude Platform on AWS | Beta | None listed |
| Claude Models on Google Cloud (Anthropic managed) | Beta | None listed |
| Amazon Bedrock | Beta | `coordinator` type only; no advisor models |

**What must the agent do?** The `type` field of the agent's `multiagent` block can be `coordinator` or `multiagent_20261001`.

- For delegating tasks to subagents that you list, either type works.
- For consulting an advisor, a model that gives the primary thread guidance, either type also works, except on Amazon Bedrock, which offers no advisor models.
- For starting workflow runs, which are programs that run many agents in the background, choose `multiagent_20261001`.
- For letting the agent define subagents itself, choose `multiagent_20261001`.

The last two needs rule out Amazon Bedrock, where `multiagent_20261001` is unavailable.

**Which data handling terms apply?** For `/v1/agents`, `/v1/sessions` and `/v1/environments`, the feature is not eligible for zero data retention (ZDR). The one exception is self-hosted Managed Agents under Legacy ZDR. A session is a stateful resource, and its transcript remains until you delete it. HIPAA eligibility is also absent, and that holds for every Managed Agents sub-feature.